**Proof needed before the direct route closes**

Removing the pods' direct route from the Helm egress policy disconnects any Claude Enterprise MCP tunnel client that still reaches Anthropic directly. Such a client, which lacks the forward proxy's address, still passes the `relay authenticated` log check, so that check is no basis for the change. The needed proof is that each of the two `relay.anthropic.com` hostnames has a `path` line naming the forward proxy and an `auth` line starting with `OK`. That output comes from the tunnel client's `doctor` command, which must pass on every pod.